At a plumbing company, the dispatcher Carlos wants one morning screen showing the voice messages that callers left overnight across the whole Zoom account. The prototype his colleague built asks only for permission to see Carlos's own messages.

The difference lies in one extra API. Zoom's classic OAuth scopes, the named permissions of an app, are listed in the `classic-scopes.md` reference of the Zoom plugin in Anthropic's `knowledge-work-plugins` repository. The scope `phone_voicemail:read` views your call voicemail information and is associated with four APIs: Get voicemail details, Get user voicemail details from a call log, Get user's voicemails, and Download a phone voicemail.

Its wider counterpart, `phone_voicemail:read:admin`, views all users' call voicemail information. It lists those same four APIs and adds Get account voicemails. Since Carlos wants the whole account's messages, his colleague should switch to `phone_voicemail:read:admin`.